**Q: I've used both the OpenAI and Anthropic APIs, and they switch off parallel tool calls differently. Which style did the MCP sampling proposal lean toward?**

It leaned toward Anthropic's. SEP-1577 (Sampling With Tools, created 2025-09-30), which brought tool calling to Model Context Protocol sampling, compared the two idioms. OpenAI uses a top-level param, `parallel_tool_calls: false`. Anthropic nests the switch in the tool choice, as `tool_choice.disable_parallel_tool_use: true`.

The proposal preferred the Anthropic form because the value is false when unset, which means parallel tool calls are allowed by default. That preference did not survive as a field: a Nov 10 update removed the flag from the sampling `ToolChoice` interface, leaving only `mode`. SEP-1577 is Final and records the design as accepted, so later protocol changes appear only in the current specification.